When a teacher says "I need to see who got it before I move on." about a math lesson, the request is implicit but it still calls for a formative check. So does an explicit ask to create, write, generate or design a check for understanding, formative check, quick check or exit ticket for a math concept or standard. Both kinds of request are the stated triggers for Anthropic's `k12-check-for-understanding` skill, whose description says loading it comes first, ahead of clarifying questions about grade, standard or topic.